**Q: We hit Claude through batches overnight and through the OpenAI SDK during the day. How does a structured outputs schema failure show up in each?**

In neither one does it look like a failure at first glance. On models later than Claude 5.5, the stop reason `schema_enforcement_failed` marks a response that didn't match your schema, and each route presents it differently:

- **Batch results:** the result type is `succeeded`, so that label doesn't prove the JSON matches your schema.
- **OpenAI SDK compatibility:** `finish_reason` is `length`, the same value you see at the token limit.

For the daytime path, that means `length` alone can't distinguish a schema enforcement failure from running out of tokens. Don't parse the output in either situation.